**Go or no-go guide: is a new end customer ready for EFS traffic on Google Cloud?**

Use these gates for a new end customer on your product and bucket, with Enterprise Frontier Safeguards (EFS, beta) on Claude Models on Google Cloud (Google managed). EFS puts retained prompts and responses in your bucket. The code uses the Python SDK.

**Gate 1: do they match the eligibility list?** Download Anthropic's list and compare. With a match, keep the `elst_` ID. Without one, ask your Anthropic account team.

**Gate 2: do they have an eligible user profile?** One beta call creates it and marks it eligible, given the list ID and your default workspace's ID:

```python
import anthropic

profile = anthropic.Anthropic().beta.user_profiles.create(
    name="Example Co",
    policy_attestations={
        "efs_edc_20261119": {"type": "list", "eligibility_list_id": "elst_..."},
    },
    workspace_id="wrkspc_...",
    betas=["platform-efs-attestation-2026-11-05"],
)
```

**Gate 3: does the request carry the ID?** Once the profile is active, install the SDK's Google Cloud support and pick a region with a saved bucket. The `user_profile_id` parameter sets the `anthropic-user-profile-id` header:

```python
from anthropic import AnthropicVertex

client = AnthropicVertex(project_id="my-project", region="us")
message = client.messages.create(
    model="claude-fable-5-2",
    max_tokens=256,
    messages=[{"role": "user", "content": "Hello"}],
    user_profile_id=profile.id,
)
```

If your service relays customers' headers, overwrite that one.

**Gate 4: did the test land?** Treat the first request as a test and list the bucket:

```bash
gcloud storage ls --long --recursive gs://YOUR_BUCKET_US/slab/
```

A fresh file should be there within a few minutes. Send real traffic only after you see it.